**Only our senior editor can tell whether the argumentative essays from our Claude app actually hold together. How does that fit into an eval?**

Use a human spot-check as the grading method. It exists for outputs where even a rubric (a written list of quality criteria) is hard to put down, with "does this legal brief demonstrate sound reasoning?" as the typical kind of question. Pick a small, curated subset of cases and have your editor grade those by hand. For this sort of output, a handful of human-graded examples may be worth more than a hundred model-graded ones.

The cost is frequency. Each run now depends on a person's time, so hand grading limits how often the eval can run. Say so to the team when you propose it.